# Choosing a build command in the code-modernization plugin

The code-modernization plugin for Claude Code, in Anthropic's `claude-plugins-official` marketplace, has three build commands. The phased plan it writes recommends one of them, and the choice follows from the kind of move you want.

**Are you staying on the same technology and moving to a newer version?** Run `modernize-uplift <name> [source-version] [target-version]`. Typical moves are .NET Framework to .NET 8, Java 8 to 17, and Spring Boot 2 to 3. Your code is kept, and only what the new version breaks gets fixed, guided by a catalog of the breaking changes this particular code runs into. One pilot unit goes first and its lessons are written down; the rest follows in batches. As proof, the same test suite runs on both versions.

**Are you changing technology while the old system keeps running?** Run `modernize-transform <name> [module] [target-stack]`, which works one module at a time. You approve a plan, tests pin the old behavior, and the module is rewritten idiomatically. For proof, old and new code receive the same inputs and a script compares them.

**Are you rebuilding on a new architecture?** Run `modernize-reimagine <name> [target-vision]`. It mines a spec from the code, puts an architecture through review and approval, and then scaffolds services with executable acceptance tests.

**Are you moving the system as it is, or buying a product in its place?** These options are called Rehost and Replace. The plugin's README notes that neither changes code, so none of the three build commands applies. The plugin's analysis remains useful in both cases.

In each command, `<name>` is the short label you chose for the system, made of letters, digits, `-` and `_`.